"Remove the mark and keep the user profile" is the Claude Platform procedure that ends Enterprise Frontier Safeguards (EFS) for a customer who won't be served with zero data retention (ZDR). It has three ordered steps:

1. Move the customer's traffic off EFS.
2. Remove the eligibility mark from their user profile.
3. Retrieve the user profile and check the `programs.efs` field (`Programs.Efs` in C# and Go).

A customer who will be served with ZDR gets only the first step and keeps the mark.